**My billing spreadsheet has a single "cache read" cell for every Fable model. A teammate says that's wrong. Is it?**

Your teammate is right, because the cache-read price depends on the model. Per MTok (million tokens), a read from the prompt cache costs:

- Claude Fable 5.2: $0.20
- Claude Fable 5.1: $0.25
- Claude Fable 5 and Claude Mythos 5: $1

On Claude Fable 5.2 and Claude Fable 5.1 the read price is 0.025x the input price ($8 and $10 respectively). That multiplier doesn't hold for Claude Fable 5 or Claude Mythos 5, whose reads cost four times what Claude Fable 5.1 charges.

Add write columns too. On Claude Fable 5.2, cache writes cost $10 per MTok for 5-minute caching and $16 per MTok for 1-hour caching.